An analysis that waves away its competitors becomes useless, so a brief should state honestly where rivals are strong. It should also be built around customer concerns, since buyers have no interest in how elegant a product's architecture is, however much product teams value it. Both points are among the tips in Anthropic's competitive-brief skill, which belongs to the product-management plugin in anthropics/knowledge-work-plugins.